# How to control and inspect skills in the Claude Code slash command menu

These steps cover skills kept in `/skills/` directories, such as `~/.claude/skills` or `.claude/skills`. They rest on changes in Claude Code 2.1.0 (January 7, 2026) and 2.0.74 (December 19, 2025), so check your version first with `claude --version`.

**1. Look for the skill in the menu.** The slash command menu is the list of commands offered when you type `/`. Version 2.1.0 made skills from `/skills/` directories visible there by default.

**2. Hide a skill that does not belong there.** Visibility is opt-out. Add this line to the frontmatter, the metadata block of the skill:

```yaml
user-invocable: false
```

**3. Expect the suggestions to follow your habits.** The 2.1.0 release improved skill suggestions to prioritize skills that you used recently and skills that you use frequently.

**4. Watch the skill run.** Also in 2.1.0, skills gained a progress display. Tool uses appear as they happen during execution, which lets you follow what the skill is doing before it finishes.

**5. Review skills in the context view.** Run:

```text
/context
```

Version 2.0.74 improved this visualization. It grouped skills and agents by source, showed slash commands, and sorted by token count. The grouping tells you where a given skill or agent comes from, and the sorting helps you compare entries by their token counts.